**Q: Week one of an enterprise agent project. What do I request from other teams?**

Alexander Bricken's article for Anthropic, "Don't let infrastructure slow down your agent build" (December 14, 2026), lists eight requests for the first week:

1. Production data access
2. Backend access and capacity
3. Test case schema and data intake
4. An MCP gateway, which is one authenticated endpoint in front of the MCP servers the agent uses to reach your systems
5. An agent runtime
6. An observability platform
7. An evaluation harness
8. Security and compliance requirements

For each item, the article gives what to ask for, who usually owns it and what can slow it down. Its reasoning is that these requirements often depend on other teams, and the delays accumulate.